A procurement director named Hugo is sponsoring an agent that will review purchase requests. His senior buyers are willing to supply examples of good answers, but nobody has told them how many to write or in what form.

Anthropic's article "Don't let infrastructure slow down your agent build" (December 14, 2026) handles this under test case schema and data intake, one of its week-one requests. The ask has two parts: an agreed schema, meaning a fixed format, for test inputs and expected answers, and 5 test cases written by experts.

Ownership is usually shared among the business sponsor, the experts, data governance and system owners. Hugo is therefore one of the owners, along with his buyers. Anthropic warns that expert availability and data access sign-off can slow the request down, so he books the buyers' time and starts the sign-off in the first week.